**Most of my tickets are routine and a handful are hard. Must I pay for a top Claude model on all of them?**

No. This workload shape suits the advisor tool on a cheaper driver. The driver is the less expensive model that runs the work, and the advisor tool is what it consults on the hard cases. The weak point is deciding when a consult happens. Look for a cheap signal that marks a ticket as difficult and gate the consult on it. Without such a signal, the driver has to recognize hard cases on its own, which is the situation to watch out for. Multi-model architectures exchange cost for intelligence, so validate this setup against an eval before adopting it.